**How do I hook Slack up to Claude?**

*First time doing this, and we're on a Team plan. What are the steps?*

Slack is a cloud service, so you need a web connector. On Team and Enterprise plans, an organization Owner must add that connector for your organization first. After that:

1. Find the connector in the connector directory, or click + > Connectors in any chat.
2. Select it and click Connect.
3. On the service's login page, where you're redirected, sign in with your existing credentials.
4. Review the specific permissions Claude requests, then authorize access.
5. Return to Claude and test with something simple, like "Can you access my Slack?"

The same steps apply to other cloud services. Claude can then search, read and in some cases act there, depending on the permissions granted.